**The "List Tools" button in the MCP Inspector**

"List Tools" is a button in version 1 of the MCP Inspector, the Python MCP SDK's browser-based tool for testing Model Context Protocol (MCP) servers. Clicking it showed all the tools available on the server. Version 2, which `mcp dev` now starts, has no such button: its Tools tab lists the server's tools without that step.